Dmitri pasted his firm's entire writing guide, about 4,200 characters, into the Claude Desktop setting that adds company guidance to Claude's system prompt. He assumed that at worst the ending would be cut off. Instead none of the guidance applies, and the app reports a configuration error. A colleague also found that Intune would not take the text as several lines.

Both symptoms follow from how `organizationInstructions` (string, since version 1.37937.0) works on third-party (3P) deployments. A value longer than 3,000 characters is ignored with a configuration error; Claude Desktop does not shorten it. Dmitri has to trim the text to 3,000 characters or fewer himself.

Line breaks depend on the delivery method. The Group Policy (ADMX) and Intune text box holds a single line. JSON, `.mobileconfig` and `.reg` files keep line breaks:

```json
{ "organizationInstructions": "Write short paragraphs.\nCite ticket numbers." }
```